**I think I remember the Perspective AI connector having tools for participants and templates too, apart from the study and automation ones. Did I get that right?**

You did. The Perspective AI connector for Claude lists two participant tools, `participant_invite` and `participant_search`, and two agent template tools, `agent_template_get` and `agent_template_search`. Three further tools stand on their own in the list: `campaign_get`, `integration_manage` and `onboarding_start`. These seven appear in the Claude marketplace listing next to the tools prefixed `perspective_`, `automation_` and `conversations_`, and together they make up the toolset Claude uses for Perspective AI's AI-moderated customer research.